**Individual verification in the Cyber Verification Program**

Individual verification is the path in Anthropic's Cyber Verification Program (CVP) for people applying for themselves, such as independent researchers, open-source maintainers, or bug bounty hunters. Individuals can apply only for Defense Access, the tier for defensive work that includes malware analysis and vulnerability triage and validation. An application for Defense Access can be made with a Pro, Max, Ultra, Team, Enterprise, or API plan.